`earnings-preview-single`, the earnings preview skill in the S&P Global plugin, defines how its two kinds of valuation ratio are built. LTM (Last Twelve Months) ratios use the sum of the most recent 4 reported quarters. NTM (Next Twelve Months) ratios use the sum of the next 4 quarterly consensus mean EPS estimates, obtained from `get_consensus_estimates_from_identifiers`. A single annual figure is not accepted for NTM.